**Giving Claude Code custom environment variables in a workflow**

To run Claude Code in GitHub Actions with variables such as `ENVIRONMENT` set to `staging` and `DEBUG` set to `true`, write them as JSON inside an object named `"env"`:

```yaml
settings: |
  {
    "env": {
      "ENVIRONMENT": "staging",
      "DEBUG": "true"
    }
  }
```

The block goes under `with:` in a step that uses `anthropics/claude-code-base-action@beta`. The input that receives this JSON in the Claude Code Base Action is `settings`.